"Privacy Policy Monitor — Sweep Report" is the title of the template that the policy-monitor skill of the privacy-legal plugin (anthropics/claude-for-legal) uses after scanning saved outputs against the privacy policy. Its opening lines are:

```markdown
**Date:** [date]
**Outputs scanned:** [N files] | **New since last sweep:** [N files]
**Gaps found:** [N] REQUIRED | [N] ADVISABLE
```

Four sections follow these counts: REQUIRED updates, ADVISABLE updates, No action needed, and Next steps.